**Logging and dump fields of `InitParam`**

`InitParam` carries four fields for logging and crash dumps in the Zoom Meeting SDK for Windows. `enableGenerateDump` enables crash dumps and `enableLogByDefault` enables logging. `uiLogFileSize` is the log file size in MB, with a default of 5. `strLogFileFolder` holds a custom path for the log folder. The partner-built Zoom plugin in Anthropic's knowledge-work-plugins repository shows them declared like this inside `tagInitParam`:

```cpp
bool enableGenerateDump;            // Enable crash dump
bool enableLogByDefault;            // Enable logging
unsigned int uiLogFileSize;         // Log file size (MB, default: 5)
const wchar_t* strLogFileFolder;    // Custom log folder path
```